Oren's dependency-audit skill involves a lot of digging, and he wants that work done apart from his main Claude Code conversation. He also needs the findings back before he moves on, since his next step depends on them.

Setting `context: fork` in the `SKILL.md` frontmatter runs the skill in a forked subagent context. The `agent` field picks which subagent type to use when `context: fork` is set. A third field, `background`, applies only with `context: fork` and defaults to `true`, which runs the subagent in the background. Oren sets it to `false`, so Claude Code waits for the subagent's result in the turn that invoked the skill.

```yaml
---
name: audit-deps
description: Audit dependencies for outdated packages
context: fork
background: false
---
```